# How to follow a tool call sent to the user's computer

In a remote session transcript from the Compliance API, a control block (`type: "control"`) with the `subtype` `remote_tool_call` records the server sending the user's computer a request about a tool call. These steps connect such blocks to the rest of the transcript.

1. **Group by `request_id`.** A request and its answers share this value. It is null when not known or withheld, so some blocks stay ungrouped.
2. **Set copies aside.** `replay` is true on a copy of an earlier event. Null means either that it is not a copy or that this is not known.
3. **Join on `tool_use_id`, not on the name.** The ID points to the `tool_use` block, which may not be returned. `tool_name` on a `remote_tool_call` is the computer's name for the tool and can differ from that block's `name`. Both fields are null when not known or withheld.
4. **Note the `host`.** It names the computer the call was for, as the session reported it. A `remote_tool_result` (the server's refusal) has it too, and shows `unknown` if its request named none.
5. **Compare `input_sha256`.** It is the SHA-256 hash, in hexadecimal, of the arguments sent, identical for identical arguments. A request asking what became of a call may lack that call's arguments.
6. **Read `approval_basis`.** `attested` means the call was matched to an approval from the user's Claude app, `carried` means sent as allowed on another basis without showing that a person approved, and `ask` means not sent as allowed.
7. **Read `caller_permission_mode`.** This is the mode the server sent, such as `default`, `plan` or `acceptEdits`, and it can differ from the session's own. Sessions that bypass permissions show `auto` or a stricter mode.

When the server sent the request as the session wrote it, `approval_basis`, `decision` and `caller_permission_mode` are all null. `truncated` is always false on control blocks.